**Why `message.content` misses the blocks in TypeScript (Claude Agent SDK)**

Code ported from Python often loops over `message.content` to reach Claude's text and tool calls. In the TypeScript Claude Agent SDK, the blocks are one level deeper:

```typescript
for (const block of message.message.content) {
  if (block.type === "text") {
    console.log(`Claude: ${block.text}`);
  }
}
```

The extra level exists on two message types, `AssistantMessage` and `UserMessage`. Both wrap the raw API message in a field named `.message`, which makes `message.message.content` the correct path.